To reach people who use Claude, a startup in Anthropic's Claude Startups program can get hands-on help with building a listing and submitting it for review. Once approved, the listing shows the product to users across Claude's apps, Anthropic said on October 6, 2026. The place where these listings appear, and where Claude users find connectors and plugins, is Claude Marketplace.